**sec-default's pin on code-loading variables**

The `sec-default` mod in Claude Code refuses a person's plugin that tries to set or unset any of ten variables able to load code into a child process the engine starts, a managed hook's command among those children. Six belong to the loader: `LD_PRELOAD`, `LD_LIBRARY_PATH`, `LD_AUDIT`, `DYLD_INSERT_LIBRARIES`, `DYLD_LIBRARY_PATH` and `DYLD_FRAMEWORK_PATH`. Three concern a shell's start file: `BASH_ENV`, `ENV` and `ZDOTDIR`. The last is the runtime's options variable, `NODE_OPTIONS`.